An application that keeps sending Claude the same material, such as a long text followed by several requests about it, can get quicker replies and pay less for them. The savings come from keeping the processing that Claude did on an earlier request and applying it again rather than throwing it away. The feature that does this is called prompt caching. It helps only with content repeated exactly, and the saved work is short-lived.